**What a version retrieve adds to the list response**

The retrieve call for memory versions in Claude Managed Agents (memory stores are in beta) returns everything that a version list entry contains and one thing more: the full `content` body. C# and Go spell that field `Content`. A memory version is the immutable record created each time a memory is mutated. In the Python SDK, the version ID is the first argument and the store is named with `memory_store_id`.

```python
version = client.beta.memory_stores.memory_versions.retrieve(
    version_id,
    memory_store_id=store.id,
)
print(version.content)
```